`SKILL.md` is the file that holds the instructions of a Claude Cowork skill, which is a reusable folder that teaches Claude a specific kind of work. The file serves as a brief covering three things: what the skill does, when to use it, and how to do it. It should read like a runbook written for a new colleague, with enough specific detail that the colleague could do the work from it.